Resending a plugin create to Claude Platform's Plugins API has two outcomes with their own handling: success and `409 plugin_name_taken`. The repeated Create a plugin request can also return something else, such as `429`, which means this request was not stored and you should wait for `retry-after`, or `413`, which means it was not stored and you should fix the cause. For every such response, return to the status-by-status rules for failed uploads, which cover both Create a plugin and Create a version.